**Q: Does the Braze connector for Claude have anything for integrations or their sync jobs?**

It lists two such tools. The Braze connector's page in the Claude marketplace names `get_integration_list` and `get_integration_job_sync_status`. These are the only tools on that page with `integration` in their names, and both carry the `get_` prefix. Integrations are not covered by the connector's write support, which the listing describes as limited to content blocks, email templates, and media library asset uploads. The two integration tools appear alongside tools for campaigns, canvases, catalogs, and events in a connector that spans 16 categories of Braze tools.